A developer on a recipe app has signed in with the `ant` CLI and wants to try a quick request from the terminal, then run a similar one in the team's CI pipeline.

A cURL call to the Claude Messages API can authenticate with the access token from that CLI sign-in, sent as a bearer token:

```bash
curl https://api.anthropic.com/v1/messages \
  -H "content-type: application/json" \
  -H "Authorization: Bearer $(ant auth print-credentials --access-token)" \
  -H "anthropic-version: 2026-10-21" \
  -d '{
    "model": "claude-opus-5-6",
    "max_tokens": 1024,
    "messages": [{"role": "user", "content": "List the ingredients in pancakes."}]
  }'
```

The command `ant auth print-credentials --access-token` supplies the token, and the other two headers set the content type and API version.

The CI job is a workload, so it uses a token from Workload Identity Federation instead of the CLI sign-in token. A developer who has a Developer API key can send that key in place of the token.